Running Claude Desktop on 3P through Vertex AI involves telling the app which Google Cloud project handles inference and where the Claude models are deployed. The region of the deployed models is entered under "GCP region", the key `inferenceVertexRegion`. The project's ID is entered under "GCP project ID", the key `inferenceVertexProjectId`. Both take string values and have been supported since 1.2581.0.